**Finding the cost of fast mode and effort levels in Claude Code**

Three questions about Claude Code spending map to three attributes on the OpenTelemetry metric `claude_code.cost.usage`. Fast mode requests are the ones tagged `"fast"` in `speed`; other requests have no such attribute. The level applied, one of `"low"`, `"medium"`, `"high"`, `"xhigh"`, or `"max"`, appears in `effort`, which is missing whenever no level was sent, as with a model lacking effort support. The identifier of the model that served the request, such as "claude-sonnet-5", is in `model`.